**Testing the claude-quickstarts Vercel demo**

`ant beta:sessions create` starts a test session for the Vercel self-hosted sandbox demo in Anthropic's claude-quickstarts repository, and `vercel logs` shows the function's response. Here `$agent` and `$environment` hold the IDs read from `claude-lock.json`:

```sh
ant beta:sessions create --agent "$agent" --environment-id "$environment" \
  --initial-event '{type: user.message, content: [{type: text, text: "Which tools do you have? Try each one."}]}'
vercel logs <project>.vercel.app
```

The Sandbox's own `[runner]` lines appear in the Vercel project's Observability -> Sandboxes tab. The function also copies the runner's first 30 seconds of output into its own log, so a crash on start shows in `vercel logs` alone.